**Taste dimensions in agent evals**

Taste dimensions are the qualities of an agent's work that a programmatic check can't see. For a Claude coding agent, examples are readability, the minimality of the diff and the quality of the PR description. They are the only place for a model-based judge, either a rubric judge or a pairwise judge that compares two outputs, in an eval of an agent that acts on an environment. The score itself rests on code that inspects the end state left in the workspace, with the judge layered above it.